**One customer needs a different system prompt for a single Claude Managed Agents run. Can I add `system` as a top-level argument to `sessions.create()` just this once?**

No, that is the wrong place for it. In Managed Agents (beta), `model`, `system`, `tools`, `mcp_servers` and `skills` are fields of the agent object, the persisted config that you define through `agents.create()`. Passing `model`, `system` or `tools` at the top level of `sessions.create()` is a mistake even for a one-off run.

Your case has its own route: override the agent configuration for that one session. The session still references the existing agent. If the new prompt should instead become the default for new sessions, update the agent with `POST /v1/agents/{id}`, or edit its file and re-run `ant apply` if that command manages the agent.